Fallback serves Claude API apps whose users should still get an answer after the first model declines. Following a refusal, where a safety classifier stopped the response, the identical request goes to a different model. Safeguards are specific to each model, which is why the second one can usually respond. The trade-off is that the reply comes from that second model, and it might be less capable than the first choice.